Larger modernization investments can be justified with concrete examples of delivered value, and successful early projects provide those examples while also winning support inside the organization. One way to get them is to leave core business systems for later and first refactor non-critical modules or migrate systems with fewer dependencies, refining practices along the way. Anthropic offers this iterative approach as an option that development teams might take, in its guide The Code Modernization Playbook.